# What to tell a budget owner about dynamic workflows and async tools in Claude Managed Agents

Two features of Claude Managed Agents affect spending, and whoever pays for the agent should hear about both before the first session, which is one run of the agent.

## Dynamic workflows

A job that uses more than one agent runs through dynamic workflows. Good candidates are reviewing hundreds of documents, cross-checking many sources and applying one step to many items. Setup has three parts. The agent config carries this field:

```yaml
multiagent: {type: "multiagent_20261001", workflows: {type: "enabled"}}
```

The system prompt includes a line stating which kinds of tasks call for a workflow run. The session gets a budget, because each agent in a run consumes tokens.

The budget owner should know that workflows are on and what they do for this job. They stay off for a simple job, when the user has ruled them out, or when the agent's cost has to be kept down.

## Async tools

With async tools, the agent continues its work and replies to messages while tool calls are still in progress. A pending approval blocks only its own call. The general recommendation is to turn them on. They can add cost, though, and there are cases for leaving them off, so the budget owner should know that they can be switched off.

## A sample summary

"The agent compares each claim in the market study against many sources, so dynamic workflows are enabled and the session has a budget. Async tools are on, which lets you message the agent while its calls run. They may raise the cost, and we can disable them."